**A 403 when fetching members' saved instructions**

A 403 Forbidden response to a request for members' saved Claude instructions can come from a missing scope on the Compliance Access Key. Although the path begins with `/v1/compliance/organizations/{org_uuid}`, holding `read:compliance_org_data` alone does not grant access. The scope needed by the Claude Compliance API's `user_preferences` endpoint, a beta feature for Claude Enterprise organizations only, is `read:compliance_user_data`.